You change a Claude Tag channel's `slack` IDs in Terraform, and the plan errors before anything is applied. The same would happen if you deleted the resource block or ran `terraform destroy`, because all three destroy the channel resource. You never had to request this safeguard; it's active by default, and imported channels have it as well. It comes from `deletion_protection` being `true` on `anthropic_beta_claude_tag_slack_channel`, part of the beta Claude Tag API support for Claude Enterprise organizations.